**We run some automation with nobody in the loop. I've heard that the what-if-the-scaler-built-this skill has a check for that case and that it covers blast radius. Correct?**

Yes, going by the Claude marketplace listing for "What If the Scaler Built This", the plugin by Lex from SigmaStudioz that contains the skill. The listing calls this step a runaway check and aims it at "automation that acts alone". The skill's description adds that the check includes blast radius, the common engineering term for how far the damage from a failure can spread. The runaway check is one of four things the skill examines before a plan is committed to. The others are the smallest real test that can fail, the multiple at which the plan breaks, and isolated parts rolled out in waves.